`/legal-clinic:build-guide`, a skill in Anthropic's legal-clinic plugin, asks the supervisor which clinic the guide is for: Immigration, Housing, Family, Transactional, Criminal defense, Consumer or Other. When the answer is "Other," it asks for a short name. That name becomes the guide's filename in lowercase, hyphenated form, as in these examples:

```
immigration-removal-defense.md
transactional-nonprofit.md
```